**Q: Am I right that the skills in the plugin-dev plugin describe themselves in the third person? Is that a deliberate convention?**

Yes, it is one of five documentation standards that all skills in plugin-dev, Anthropic's Plugin Development Toolkit for Claude Code, follow. Descriptions are written in the third person, in the form "This skill should be used when...". The other four standards are these:

- Skills have strong trigger phrases so that they load reliably. For example, "create a hook" is a trigger phrase for the hook-development skill.
- The writing uses imperative/infinitive form throughout.
- The content is based on official Claude Code documentation.
- The skills take a security-first approach with best practices.